Hybrid is the custom UI approach for the Zoom Meeting SDK on Windows that combines SDK rendering through `ICustomizedVideoContainer` with raw frames from `IZoomSDKRenderer` in the same application. According to the Meeting SDK (Windows) skill of the Zoom plugin in Anthropic's knowledge-work-plugins repository, it fits when a developer wants the easy SDK rendering for the main meeting view but also needs raw frames for specific purposes. The skill gives recording and one pop-out window as examples of such purposes.